Settings in Claude for Android is opened from a control at the bottom of the app's side menu. The control has three possible appearances: a gear, the user's initials, or the user's photo. Whichever one is shown, tapping it leads to Settings, which is where a person goes to sign up for the Claude Pro plan.